**`permission_policy` for the `web_search` and `write` tools**

`permission_policy` is an optional attribute of the `web_search` and `write` tool configs in `anthropic_beta_bedrock_agent`, the Anthropic Terraform provider's resource for a Managed Agents agent on Amazon Bedrock. It controls whether calls to the tool are auto-approved or require confirmation. Under `web_search`, the policy offers three options, `always_allow`, `always_ask` and `auto`, and none of them has nested attributes.

```terraform
web_search = {
  permission_policy = { always_ask = {} }
}
```